A research lab manager keeps protocols and equipment guides as written pages in his team's work tool. He wants to check which operations an AI assistant would have on those pages before he recommends the connection to the group.

In MeisterTask those pages are Notes, and MeisterTask's listing in the Claude marketplace names the note tools of the MeisterTask MCP server, which connects a workspace to an AI assistant once authorized. They include:

```
mt_notes_create
mt_notes_get
mt_notes_batch_get
mt_notes_list
mt_notes_delete
mt_notes_children_list
mt_notes_favorites_list
mt_notes_groups_list
```

Going by their names, `mt_notes_create` and `mt_notes_delete` add and remove notes, while `mt_notes_get` and `mt_notes_batch_get` retrieve them. Four list tools round out the group: `mt_notes_list`, `mt_notes_children_list`, `mt_notes_favorites_list` and `mt_notes_groups_list`. All of them share the `mt_notes_` prefix.